A pipeline that uploads or deletes plugins in a Claude Enterprise organization sends `POST` and `DELETE` requests to the Plugins API, so its Enterprise Admin API key uses the `write:plugins` scope. A job that only lists or looks up plugins sends `GET` requests, which accept `read:plugins`, and two further scopes allow reading too. An integration that reads and writes can use one key granted both `read:plugins` and `write:plugins`.